The tres-cost-basis skill, which belongs to the TRES Finance plugin for Claude Code, tells Claude to suggest triggering a cost basis recalculation after three kinds of change. The first is a bulk fiat edit with `bulkFiatEdit`, the second is creating a reevaluation with `createReevaluation`, and the third is setting spec-ID lot disposal rules with `setSpecIdRules`. In each case the recalculation is offered to the user as a suggestion.